**Running `claude /login` for a Remote Control server**

`claude /login` is the fix when Claude Code's `Remote Control could not renew this computer's connection` warning tells you to run it. The warning comes from a `claude remote-control` server that couldn't renew its connection's credential with your claude.ai login. Open another terminal on the machine that runs the server and enter:

```bash
claude /login
```

Then sign in with your claude.ai account. The second terminal has to be on the server's machine.